**Q: I'm drafting a protocol with Anthropic's clinical-trial-protocol skill. Does its FDA template cover everything the sponsor has to do about adverse event reporting?**

No. The skill, in the anthropics/healthcare GitHub repository, includes an NIH/FDA protocol template named FDA-Clinical-Protocol-Template.md. Its Section 8.3.5 (Adverse Event Reporting) and Section 8.3.6 (Serious Adverse Event Reporting) address what investigators are responsible for reporting. Both open with the same caution: sponsors have additional responsibilities under regulations that the template does not describe. Those sponsor duties should be incorporated into the relevant standard operating procedures (SOPs). The template does quote some sponsor deadlines from the regulations, but it is not a complete account of a sponsor's obligations.